Files uploaded through the Files API, jobs submitted to the Message Batches API and Anthropic-hosted stateful applications have something in common on Claude Platform: zero data retention (ZDR) does not cover them. That places them outside the Compliance API audit record of Anthropic personnel viewing customer content as well, since the record reaches only APIs and features within ZDR's scope. The feature bound by this limit is Access Transparency.